A freelance translator keeps one Gmail address for agency work and another for direct clients, each with its own Google Calendar. A client asks for a call next week, and she wants a free hour without flipping between two calendars. She also needs an old quote and cannot remember which inbox holds it.

Claude lets her connect more than one Gmail, Google Calendar, or Google Drive account. Once both of her accounts are connected, a single chat covers them: she can search all her inboxes for the quote and find a time that works across her calendars. She sets this up by opening Gmail or Google Calendar in Customize and choosing Add another account. Multiple Google accounts are in beta on the Free, Pro, and Max plans.